# Troubleshooting Model Grader Scores

A model grader is the part of a prompt evaluation that uses another AI model to score an output, usually from 1 to 10. These entries follow the Python workflow in Claude Academy's Claude with Amazon Bedrock course.

## Symptom: most scores land near 6

**Likely cause.** The grading prompt requests a number and nothing else. The course observes, about models in general and not a specific version, that they tend to default to middling scores around 6 when no supporting context is requested.

**Fix.** Ask for strengths, weaknesses and reasoning alongside the score:

```text
Provide your evaluation as a structured JSON object with:
- "strengths": An array of 1-3 key strengths
- "weaknesses": An array of 1-3 key areas for improvement
- "reasoning": A concise explanation of your assessment
- "score": A number between 1-10
```

## Symptom: the scores are not fully consistent

**Explanation.** This is a known limitation, since model graders can be somewhat inconsistent. They still provide a starting point for measuring prompts and improving them systematically.

## Symptom: many individual scores, no overall figure

**Fix.** Average across the whole dataset. Collect one result dict per test case, each with a "score" key, into a list named `results`, then take the mean:

```python
from statistics import mean

average_score = mean([result["score"] for result in results])
print(f"Average score: {average_score}")
```

In the course, these lines belong to a function called `run_eval(dataset)`, which fills `results` by calling the per-case function `run_test_case` on every test case. The average is a concrete metric for tracking how a prompt performs over time.